**What does `createMcpExpressApp()` set up that I'd otherwise wire by hand, and what changes when I listen on 0.0.0.0?**

`createMcpExpressApp()` comes from `@modelcontextprotocol/express`, the Express package for v2 of the MCP TypeScript SDK, and it does two things. It installs `express.json()`, and on localhost binds it validates the `Host` and `Origin` headers, which blocks DNS rebinding attacks. When you bind all interfaces with `0.0.0.0`, name the hosts you serve in the `allowedHosts` option:

```typescript
import { createMcpExpressApp } from "@modelcontextprotocol/express";

const app = createMcpExpressApp({ host: "0.0.0.0", allowedHosts: ["mcp.example.com"] });
```

Replace `mcp.example.com` with the hostname your server answers on.